"Is this system (a) proposed and not yet built, (b) in pilot, (c) live in production, or (d) live and scaled?" This question fixes an AI system's deployment stage, and two more accompany it. One seeks a rough count of the individuals affected each month or year, plus the time the system has been in operation. The other looks for earlier assessments and for any decisions that were challenged, appealed or reversed. All three come from the intake step of `aia-generation`, the AI impact assessment skill in Anthropic's claude-for-legal repository.